`NextMessage(ctx)` hands back a message and an error on each call to the Go SDK's tool runner, a beta helper for tool use on the Claude API. A `for` loop handles a non-nil `err` first and breaks when `message == nil`, which means the conversation is complete. The runner itself comes from `client.Beta.Messages.NewToolRunner`, which takes a slice of tools and an `anthropic.BetaToolRunnerParams` containing `BetaMessageNewParams` and `MaxIterations`.

```go
for {
	message, err := runner.NextMessage(ctx)
	if err != nil {
		log.Fatal(err)
	}
	if message == nil {
		break // conversation complete
	}
}
```